**Python: complete the request and count the transformations**

To have the Claude API discard thinking blocks whose earlier content changed (a failed prefix check) and then report how many input transformations the response lists, a Python program uses the beta messages client. This example targets Claude Sonnet 5.6 with adaptive thinking. It's a first turn, so the count is zero.

```python
import anthropic

client = anthropic.Anthropic()

response = client.beta.messages.create(
    model="claude-sonnet-5-6",
    max_tokens=16000,
    thinking={
        "type": "adaptive",
        "block_binding": {"prefix_mismatch_behavior": "drop_block"},
    },
    messages=[{"role": "user", "content": "Is 391 a prime number?"}],
    betas=["thinking-binding-controls-2026-08-01"],
)

count = len(response.input_transformations or [])
print(f"Input transformations: {count}")
```

Dropped blocks aren't billed, but dropping can cost more. The value responsible is `"drop_block"` in `prefix_mismatch_behavior`.